Empty messages that appear in a conversation history with Claude on Amazon Bedrock can point to a flaw in the tool integration. They show up after turns where Claude needed no tool, for example when it replied directly to "What is 1+1?". The cause is code that always tries to process tool results and append them, whether or not a tool was requested. The remedy is to look at the stop reason, the value that explains why Claude stopped generating, and append results only when it is "tool_use".